An agent in Claude Managed Agents may have MCP servers configured while its environment denies network access by default under the `limited` policy. Those endpoints can be permitted without writing each one into `allowed_hosts`. A single boolean in the `networking` block does it, `allow_mcp_servers`, which has to be turned on explicitly because its default value is `false`:

```json
{"networking": {"type": "limited", "allow_mcp_servers": true}}
```